**My users run our CLI on remote machines over SSH, and we ship a phone app too. How does the Sign in with Claude callback get back to each one?**

The redirect URI, where `auth.claude.com` sends the browser after approval, depends on the kind of app. A desktop or CLI app can use a local redirect URI. When the CLI runs over SSH, have the user forward that URI's port.

Your mobile app can use its own HTTPS redirect URI that opens the app. If that URI opens in a browser instead, the server at that URI must discard the code and redirect to an error page. These rules apply to the Sign in with Claude beta when an app waits for the result.